The Optimization Function Selection reference in the scientific-problem-selection skill of Anthropic's bio-research plugin lists four examples of custom impact metrics, meant for projects that the standard evaluation frameworks don't fit. Frugal science asks how many children in low/middle-income countries gain access to microscopy. Neglected disease work counts quality-adjusted life years saved per $100 invested. Sustainability multiplies tons of CO₂ equivalent prevented by cost-effectiveness. Equity multiplies the reduction in a disparity metric by the number of people affected.